After a two-week pause, Mei Ling Yeo wants Claude answering in her nonprofit's Slack channels again. She is bracing to rebuild the custom instructions she wrote for the grants channel and to re-add its resources.

None of that rebuilding is needed. On the Team plan, Claude Tag (Claude in Slack) comes back when she turns on **Respond in channels** on the **Slack** page, under **Claude's access > Channels > Slack**. Whatever she configured on the **Slack** page and on the page of each workspace and channel, including bundles and custom instructions, applies again.

One exception could surprise her. If a workspace had been turned off on its own, it remains off after the switch goes back on, and so do the channels in it.